A solo founder paying for API use from his own pocket wants to try a larger document set than the one with a known price, and he worries about an open-ended bill. The notebook of the knowledge-wiki quickstart (anthropics/claude-quickstarts) has two safeguards that apply to any tier, meaning any of its document sets. First, in the cell that creates the agents, it prints its own list-price estimate for the chosen corpus before the build and stops if that estimate is over `BUDGET_USD`. Second, the Claude Managed Agents session that runs the build carries the same budget as a cap. The platform stops new work at that cap, to within one model request per working agent, so the cutoff is close to the budget without being exact.